**Message template: asking for higher limits on Claude Platform on AWS without the form**

Some organizations on Claude Platform on AWS cannot use the **Request higher limits** form in the Claude Console: those with HIPAA readiness enabled, a Zero Data Retention (ZDR) arrangement, or customer-managed encryption keys (CMEK) turned on. They see **Contact sales** on the **Rate limits** page, or an error on sending, even when IAM permissions are complete.

If none of the three applies to you, check permissions before writing, because missing ones look identical. Without `aws-external-anthropic:ListAccountRateLimitIncreaseRequests`, the page silently shows **Contact sales**. Without `aws-external-anthropic:CreateAccountRateLimitIncreaseRequest`, sending fails with an error.

If one applies, send the details that the form would collect to your Anthropic account representative or to Anthropic support at support.claude.com:

```text
Models that need higher limits: <list>
Peak input tokens per minute: <number>
Peak output tokens per minute: <number>
What we are building, and why we need higher limits: <text>
Expected monthly spend: <whole US dollars>
Contact email: <one address>
```

The lines mirror the form's fields, so fill them in by the form's rules:

- **Peak tokens per minute.** Give the peak for one minute, never a daily total. The **Input** and **Output** values cover every model chosen in **Which models?**.
- **Cached tokens.** Omit cache reads from the input figure. Under cache-aware ITPM, most models do not count them toward input-token limits.
- **Free text.** The form's **What are you building, and why do you need higher limits?** field holds the use case and any model's differing numbers. It is also where you ask for a higher usage tier or spend cap, as neither has a dedicated field.
- **Expected monthly spend.** Use a whole number, without cents.